**What happens if I leave the OAuth scope blank on a managed MCP server in Claude Desktop on 3P? And is it a list or a string?**

`oauth.scope` in a `managedMcpServers` entry is one string, with the scopes to request separated by spaces. Left unset, the app requests the scopes that the server advertises.

Three situations make it required:

- The entry sets a Tenant ID (`oauth.tenantId`).
- The entry uses Auto-connect (`oauth.autoConnect`), which signs people in without a Connect press when the identity provider can do so with no prompt.
- The entry sends no resource parameter (`oauth.omitResource`).

With Auto-connect or `omitResource`, an entry that misses its required settings is not loaded.